`OAuth token revoked` is an authentication error in Claude Code. Four related messages belong to the same category:

- `API Error: 401 OAuth` followed by `token has expired`
- `Failed to authenticate: OAuth token revoked`
- `API Error: 401 Invalid authentication credentials`
- `Failed to authenticate: OAuth session expired and could not be refreshed`

These errors apply across the Claude Code CLI, the Desktop app and cloud sessions.